Reshuffling a draft to fit the review template, re-arguing decisions already settled in Slack, and discovering conflicts in the middle of a design review are three problems that prompt wording can head off. In Claude Cowork, listing the sections in order addresses the first, asking Claude to cite where each decision came from addresses the second, and an explicit request to flag contradictions addresses the third. These are the three instructions behind an effective design spec prompt.